The `required` list in a Claude structured outputs schema should, as good practice, contain every property. A value that the input might not supply is then declared to allow `null`, for example with a type list. The aim is to avoid losing values, and the advice holds for any model. One caution applies to Claude 5.5 and earlier models: a property that allows `null` counts toward the limit on union types there. Below, `phone` is required yet can be `null`.

```json
{
  "type": "object",
  "properties": {
    "name": { "type": "string" },
    "phone": { "type": ["string", "null"] }
  },
  "required": ["name", "phone"],
  "additionalProperties": false
}
```